**My Claude Code session is stuffed with a long debugging back-and-forth. Can I shrink just that part and leave my opening instructions alone?**

Yes, the rewind menu can do that. Checkpoints in Claude Code serve for freeing context window space as well as for undoing edits. Run `/rewind`, select the prompt where the verbose debugging began, such as the midpoint of the session, and choose **Summarize from here**. Claude Code compresses the conversation from that point forward into a summary, while everything earlier, including your initial instructions, stays intact.

Summarizing doesn't change any files on disk. A **Summarized conversation** marker shows where the compressed messages were, and the selected prompt returns to the input field so you can edit or re-send it.